**Reading the return value of `backup_file`**

*Chatty newcomer alert! I copied the Python backup helper for Claude's text editor tool, and sometimes it hands me `None`. Also, why are the backup names so long?*

Both come straight from how the sample is written:

```python
import os
import shutil
import uuid

def backup_file(file_path, backup_dir):
    """Create a backup of a file before editing."""
    # Keep backup_dir outside the directories that Claude can edit
    backup_name = f"{uuid.uuid4()}-{os.path.basename(file_path)}"
    if os.path.exists(file_path):
        return shutil.copy(file_path, os.path.join(backup_dir, backup_name))
    return None
```

The long name is a UUID, a hyphen, then the file's base name. `None` means `os.path.exists(file_path)` was false, so nothing was copied. Otherwise the function returns whatever `shutil.copy` returns after copying the file into `backup_dir`. Call it before carrying out an edit from `str_replace_based_edit_tool`, and point `backup_dir` somewhere outside the directories Claude can edit.